A finance lead at a logistics company noticed that the spending figures in her company's Claude apps gateway ran higher than the invoices from their cloud provider. The company had negotiated a discount, but developers were hitting their monthly caps as if they paid full price.

By default the gateway's spend meter, the component that counts each developer's usage against spend limits, charges USD list price. The fix is the optional `pricing` block in `gateway.yaml`, the single YAML file that configures a Claude apps gateway. That block tells the meter what to charge instead, so spend caps and the `/effective` endpoint reflect the contracted rates.

She should keep two limits in mind. The amounts stay in USD, and the metered figures remain an estimate even after contracted rates are in place.